For plugin marketplace validation, the Claude API's beta Plugin Marketplaces reference defines three object types: one named for a plugin error and two named for plugin warnings, in singular and plural form. All three names begin with the prefix `BetaPluginMarketplaceValidationPlugin` and differ only in the ending, which is `ErrorObject`, `Warning` or `Warnings`. Written in full, the types are:

```
BetaPluginMarketplaceValidationPluginErrorObject
BetaPluginMarketplaceValidationPluginWarning
BetaPluginMarketplaceValidationPluginWarnings
```